Branch librarians skim a weekly wrap-up from a cataloging agent on Claude Fable 5.2 and call it a wall of clauses. They also want it to fit on one screen and to name every withdrawn title.

Anthropic's "Communicating clearly" system prompt text for final reports and handoffs targets the density. It includes instructions such as:

```text
Use plain words, and write in clear, understandable full sentences.
```

In Anthropic's testing on agentic tasks, the text made Claude Fable 5.2's final reports less dense and reduced the number of semicolons. On workflow automation tasks, it also shortened sentences.

The text is meant to be adjusted to the readers and the product. Depending on the use case, instructions about length or about specific details to include might be worth adding. Here the developer adds a length instruction and asks for the withdrawn titles.